**Are tool names stable enough to hard-code in Inference hooks rules?**

*We captured traffic from one Claude product and built our rules from it. Are we done?*

Not quite. The Inference hooks protocol (Claude Enterprise only) fixes which fields your AI security server receives, but not the values a particular tool shows up with. Its `tool_name`, the fields in `input`, and the values in `tool_info` (the object describing who runs or provides the tool) may vary across Claude products, vary between conversations, and shift over time.

Three habits help. Search the entire `input` for sensitive content, which works regardless of labeling. Decide what verdict unmatched calls get, because unfamiliar names will arrive. Finally, log incoming `tool_name` and `tool_info` values and review them regularly against your rules.